Checking the result of a self-hosted Claude Managed Agents rollback takes one new session. Begin by restarting any port-forward and any workers that you stopped. Next, start a session and ask the agent to run a command. A command that runs is your signal to start clients again. When the check fails, or when an earlier rollback step failed, troubleshoot the deployment.